NOT PROVEN was the final verdict on a monthly interest job rewritten from COBOL into Java 21, despite its 213 tests. Five independent checks compared it with the real COBOL program, built locally, and every one turned up something the tests had missed, among them a negative zero, a non-numeric account key and a blank field that halted the job. The fifth added fifteen inputs with malformed records and found seven further differences. This was the AWS CardDemo trial (COBOL, CICS, JCL) of the code-modernization plugin for Claude Code, which had also produced 35 rules, 8 of them critical, and a five-phase plan.